The chief technology officer of a logistics startup receives a proposal: stop maintaining fixed AI agents and have the system create one for each incoming request. He wants to know what he would gain and what could go wrong.

Dynamic agent generation is the name that Anthropic's "Building Effective AI Agents" guide gives this approach. The guide credits it with advantages in resource optimization and task-specific performance. Instead of maintaining pre-configured agents, a system can analyze a request, instantiate an agent with precisely the capabilities required, and free those resources when the task ends.

The guide also lists significant challenges that remain: the complexity of managing context, the risks of emergent behavior, and the overhead costs of creating agents dynamically. Its advice is that organizations approach the pattern as experimental territory, so the officer should weigh the proposal as an experiment.